City bus delays feed a commuter app, and its developer wants Claude's scripts to compute averages per route. His tool's description explains the inputs carefully but says nothing about what comes back.

With programmatic tool calling on the Claude API (code execution tool version `code_execution_20260120` or later), Claude's code receives each tool result as a string. The output format should be spelled out in the tool's `description`. When it says the tool returns JSON, a supported model such as `claude-opus-5-6` attempts to deserialize the result and process it in code, and more detail about the output schema helps it do that better:

```json
{
  "name": "get_delays",
  "description": "Get today's delays for a bus route. Returns a JSON list of objects with stop_name (string) and delay_minutes (number).",
  "input_schema": {
    "type": "object",
    "properties": { "route": { "type": "string" } },
    "required": ["route"]
  },
  "allowed_callers": ["code_execution_20260120"]
}
```